**Q: When did Claude Managed Agents come out, and was it generally available at launch?**

Anthropic announced Claude Managed Agents on April 8, 2026. At launch it was in public beta on the Claude Platform, so it was not a general-availability release. The product is Anthropic's suite of composable APIs for building and deploying cloud-hosted agents at scale. Two features had a narrower status than the public beta in that announcement. Multi-agent coordination was listed as a research preview with access by request, and so was the feature in which a developer defines outcomes and success criteria for Claude to iterate toward.